**Q: After `load_query_data` on resolVI, the workflow goes straight to predicting, no training. True?**

Not in the workflow from the Bio-Research plugin's scvi-tools skill (anthropics/knowledge-work-plugins). Its spatial transcriptomics reference fine-tunes the query model on the new sample for up to 20 epochs with `max_epochs=20`, and predicts only afterward. The query model is what `load_query_data` returns when new spatial data is mapped onto an already trained resolVI model:

```python
query_model = model.load_query_data(query_adata, reference_model=model)

query_model.train(max_epochs=20)

query_labels = query_model.predict(query_adata, num_samples=3, soft=False)
```

With `soft=False`, `predict` returns cell type labels, while `soft=True` would return probabilities. For comparison, the original resolVI model in the same workflow is trained with `max_epochs=50`.